A freelancer inherits a recipe-planning app whose Claude requests reach a remote grocery-catalog tool server. In the old code he finds the string `mcp-client-2025-04-04`, and he wonders whether to copy it into the new features he is adding.

That string names a version of the MCP connector, the Claude Platform feature that links the Messages API to remote Model Context Protocol (MCP) servers without a separate MCP client. Version `mcp-client-2025-04-04` is the previous one, and it is deprecated. The MCP connector is still in beta, and its beta header is `mcp-client-2026-11-21`. In the Python SDK, the call goes through `client.beta.messages.create`, and beta names are passed as a list in the `betas` argument, so that list is where the freelancer sets the header value for new code.